Chidi has been asked to assess a C command-line tool that another team owns. The code shows him how files are parsed, but only the owner knows how the tool is deployed and who controls its input. The Claude Cookbook vulnerability detection agent (April 2026, Python Claude Agent SDK, `claude-opus-4-7`) handles this gap by building its threat model in two turns of one `ClaudeSDKClient` session. In the bootstrap turn, Claude reads the code with the built-in `Read` tool and drafts context, assets, entry points and trust boundaries, threats, and open questions that the code can't answer. In the interview turn, the application owner answers those questions, and Claude refines likelihood and impact, then writes `THREAT_MODEL.md` next to the target. Chidi brings the open questions to the owner and sends the answers as the second turn. He needs authorization to assess the code.